**When is a 404 from the Access Transparency log harmless, and when should I raise it?**

Two cases are normal for the transparency log (in beta). Before Anthropic records your organization's first Access Transparency event, the log does not exist, so every endpoint returns `404` and `axt-verify` exits `3`. Separately, an inclusion proof can return `404` for an event served moments before a checkpoint covering its position was published. Retry after a short delay.

Each case has a limit. Escalate if the endpoints still return `404` more than a few days after your Activity Feed first shows an Access Transparency event, whether or not that event carries `transparency_log_leaf_index`. Also escalate an event whose proof remains unavailable a day later.